# Reading the evaluation results of the Claude Cookbook content policy enforcement pipeline

"Content policy enforcement with Claude," a Claude Cookbook guide published on August 13, 2026, builds a moderation pipeline in Python. Claude does two jobs in it: it compiles a written policy into deterministic JSON rules, and it extracts typed fields from each piece of content. A rule engine that never calls a model then applies the rules to those fields and produces the verdict.

The guide measures the pipeline against labeled samples in three domains. Its committed full run matched the expected decision on every sample:

| Domain | Correct decisions |
|---|---|
| `ad_creatives` | 10/10 |
| `product_listings` | 6/6 |
| `ugc` (community comments and reviews) | 6/6 |
| Total | 22/22 (100%) |

All of the samples, brands and policies are synthetic, and the rules illustrate the pattern rather than serving as compliance guidance.

Two patterns stand out in the per-sample results. First, more than one rule can fire on a sample. A sportsbook ad placed in New Jersey triggered both the flag rule `3.1b_text_coverage_medium` and the block rule `5.1_nj_gambling_helpline`, and its decision was `block`. The other samples that mixed block and flag rules also ended as `block`. Samples on which nothing fired, such as the clean sneaker ad and the clean blender listing, ended as `approve`.

Second, rules can carry a scope, a condition that limits where they apply, and a scope can test the context in which the content appears. Similar content therefore gets different verdicts in different places. Profanity in news comments was blocked by `1.2a_profanity_news_comments`, while profanity in the forum was only flagged by `1.2b_profanity_forum`. A wine ad that met the alcohol rules was approved, and a wine ad sent through the email channel was blocked by `5.2_no_alcohol_gambling_email`.